Lap times from past workouts sit on a swimmer's Apple Watch, and a coaching app needs Claude to pull them up when asked about progress. The developer has started drafting a loop that spots Claude's request for data, runs the lookup, and sends the answer back.

That loop is unnecessary with Claude for Foundation Models, the beta Swift package that brings Claude to Apple's Foundation Models framework on watchOS 27 and the other OS 27 betas. Client-side tools, meaning functions that execute in the app, work through the framework's `tools:` array with no changes. The developer conforms a type to the framework's `Tool` protocol and hands an instance to the session:

```swift
let model = ClaudeLanguageModel(name: .sonnet5, auth: auth)
let session = LanguageModelSession(model: model, tools: [LapHistoryTool()])
```

`LapHistoryTool` is the app's own type, and `auth` is its credential. Whenever Claude calls the tool, the framework runs it on the device.